A developer on a language-tutoring product has an old shell snippet that calls the Claude API with an API key in the `x-api-key` header. After signing in to the `ant` command-line tool with `ant auth login`, she plans to paste her new access token into the same header and leave the rest alone.

That is the wrong place for it. On the Claude API, `x-api-key` is only for API keys. An access token from `ant auth login` belongs in the `Authorization` header, sent as a bearer token. She removes the `x-api-key` line from her `curl` command and adds this one:

```bash
-H "Authorization: Bearer $(ant auth print-credentials --access-token)"
```

The inner command prints the access token of her active CLI profile, and the shell places it after the word `Bearer`.